**`anthropic` 1.x: breaking edits versus owner decisions**

`anthropic` 1.x, the Claude API's Python SDK release line after 0.x, asks for two kinds of work. Breaking edits such as renamed types are mechanical, and a type checker flags nearly all of them once 1.x is installed. Six matters are left to the project owner: the Python floor and CI matrix, import edits versus `httpx2.alias_httpx()`, reliance on sampling parameters, the model used by ported completions calls, headers spelled in two casings, and Bedrock regions and invocation metrics. An upgrade report lists these separately so that the owner can rule on each.